`allowModsToOverrideDenyRules`, an option of the `sec-default` security mod in Claude Code, is off unless its value in managed settings is the literal `true`. When the option reads as unset, settings deny rules, other denies and asks go on holding over the plugins a person installs, with the plain prompt as the exception. A second option, `allowModsToWriteUserSettings`, is read in the same manner. The form that enables it looks like this:

```json
{
  "pluginConfigs": {
    "cc-plugin-sec-default@builtin": {
      "options": { "allowModsToOverrideDenyRules": true }
    }
  }
}
```